Every time Hana, who runs a three-person recruiting agency, goes after a new client, she retypes the same long instructions about checking past contact, looking for news and folding in her notes. Sometimes the target is a company and sometimes it is a single hiring executive.

The /account-research skill in the Sales plugin for Claude Cowork covers both cases. It researches a company or a person and returns actionable sales intel. The skill is already structured to pull CRM history, public signals and notes into a single page, so Hana does not have to design that layout herself. She adds the Sales plugin, and /account-research comes with it alongside other prospecting skills, all meant as a starting point. If an admin manages plugins and the Sales plugin isn't available yet, a plain prompt asking for a one-page account brief works without it.